An attorney is meant to evaluate an incoming cease-and-desist letter before the recipient responds, ignores it or commits to a path, because the triage is a first read of the letter alone. It leaves out facts the user has not shared, registrations that cannot be verified and jurisdictional issues, and it is not advice. Claude is instructed to say this word for word when ending the in-chat triage in `/ip-legal:cease-desist`, from Anthropic's claude-for-legal ip-legal plugin. If the user is a non-lawyer, send mode's "find-an-attorney" routing paragraph is added too.